**`/todos`, `/memory` and Vertex global endpoints in Claude Code 1.0.94**

`/todos` was added in Claude Code 1.0.94 on August 27, 2025, and it listed the current todo items. In that release, `/memory` started allowing direct editing of all imported memory files. Vertex users received support for global endpoints as well, with the condition that it covered supported models only.